Consider a long Claude API session that has just compacted at a token threshold. The next request adds a definition to `tools` or rewords the system prompt, and it returns prior thinking blocks along with the history. Anthropic tried requests of this kind on Claude Fable 5.2 and Claude Opus 5.5, and they came back with a 400 error despite the fresh compaction. The error is raised by the prefix check, which those two models run.